Keeping shared Claude Skills (custom instructions for specific tasks) easy to find calls for consistent naming conventions, and prioritizing maintenance calls for tracking which skills deliver the most value. Each skill also needs a documented business purpose and a clear owner for maintenance and updates, while new team members need onboarding materials. For additional deployment options and governance frameworks, Enterprise customers can turn to Anthropic's customer success team. These are the practices Anthropic recommends for all team sizes in "How to create Skills: Key steps, limitations, and examples."